The Mollie MCP server is the component behind the Mollie plugin in the Claude marketplace. According to the listing, it turns the Mollie API into "a toolkit AI agents can use fluently". The listing names three kinds of work that agents handle through it: payments, subscriptions and account data. Its tools carry names such as `CreatePayment`, `CreateSubscription` and `GetBalance`.